**Where do I subscribe to the event that fires when someone deletes their Claude account? I want to close their account in my product at the same time.**

You can't count on such a signal: Anthropic doesn't notify an app that uses Sign in with Claude (currently in beta) when a user deletes their Claude account. What does change is that the person can no longer sign in to your app with Claude. Their account in your product is a separate matter, and what happens to it is your decision. Since the Claude route stops working for that person, give every account another way to log in.